`PairedDelta` and `SplitScore` are two types in the hillclimb state schema (v2) behind the claude-api skill's eval reports. A `SplitScore` holds a score with an optional confidence interval, and a `PairedDelta` holds an interval over per-case differences between a variant and a reference. The paired form is more powerful than setting two `SplitScore` intervals side by side, because between-case variance cancels when each case is compared with itself. As a result, the unpaired intervals of two variants can overlap while the paired delta is clearly non-zero.